**"Client-side" and what Anthropic receives**

*Claude's browser use tool is client-side, so I figured Anthropic never receives any page content. True?*

Only partly. Your application runs the browser, so the session, downloads and uploaded files remain in your environment. Claude still has to see the page, though, and it does so through the tool results you send back. Screenshots, page text and tab state in those results are API request content. They fall under the standard retention policy, or under your zero data retention (ZDR) arrangement if you have one. The browser use tool (`browser_toolset_20260801`) is eligible for ZDR, and restrictions apply to Covered Models.